# Same leftovers, different phase: when to touch them in an EFS bucket

An Amazon S3 bucket used for Enterprise Frontier Safeguards (EFS, in beta) customer-owned storage collects objects that no lifecycle rule in the setup files deletes. There are three kinds:

* **`slab/` stragglers.** Anthropic reviews each day's objects for deletion during a limited number of days. Whatever it hasn't deleted by then remains.
* **`slab-manifest/` objects.** Anthropic's software never deletes these, so their number grows.
* **Untracked `media/` objects.** Interrupted or repeated writes can produce them. They stay encrypted, and the monthly cleanup that looks for them may leave them where they are.

The right response depends on the phase that the bucket is in.

**Phase 1: a workspace uses the bucket.** Keep all three kinds as they are, like everything else Anthropic writes. If keeping them isn't possible, contact your Anthropic account team.

**Phase 2: you plan to delete the storage destination on Claude Platform, and the last data is still recent.** The storage destination is Anthropic's record of the bucket, and `slab/` and `media/` should be empty before you delete it. Don't hurry that along. Most of their contents leave unaided a few days after the retention period ends for the last data sent. Anything you delete sooner is lost data, and no warning comes from Anthropic.

**Phase 3: those few days have passed.** Now delete what remains under `slab/` and `media/`, leaving the version ID off each delete. The prefixes still aren't empty at that point, because old versions and delete markers count. Give the lifecycle rules at least 3 days after each delete to clear them.